**Worked example: raising one workspace limit and clearing another**

A workspace has two overrides on the Claude Opus 5.5 rate limit group, which also covers Claude Opus 5.6: 1,000 requests per minute and 500,000 input tokens per minute. An override is a value stored on the workspace in place of the organization's value. The team wants 2,000 requests per minute and wants input tokens to follow the organization again. One call to the Rate Limits API (part of the Claude Admin API) does both. In the Python SDK, with an Admin API key:

```python
import anthropic

client = anthropic.Anthropic()

entry = client.organization.workspaces.rate_limits.update(
    "rlt_01NwFawrTvAijwqn8AjKVBPS",
    workspace_id="wrkspc_01JwQvzr7rXLA5AGx3HKfFUJ",
    limits=[
        {"type": "requests_per_minute", "value": 2000},
        {"type": "input_tokens_per_minute", "value": None},
    ],
)
```

The `limits` array carries one or more `{type, value}` entries, and each must address a different limiter type. The integer 2000 stores an override; any integer from zero upward is accepted as a `value`. Python's `None`, which is `null` in JSON, removes the input token override so the organization's value is inherited. `output_tokens_per_minute` is not mentioned, so it keeps its current value.

The response is the group's entry, with `type` set to `workspace_rate_limit` and the same shape as one item in the workspace list endpoint's `data`. Its `limits` field contains a single item:

```json
[
  {
    "type": "requests_per_minute",
    "value": 2000,
    "org_limit": 4000,
    "source": { "type": "workspace" }
  }
]
```

The input token limiter is missing because the update response shows only the overrides left after the change. Had both overrides been cleared, `limits` would be empty. Setting workspace limits this way is not available on Claude Platform on AWS.